**Before I ship an agent that edits repos and delegates to subagents on Claude Opus 4.8, which settings should I get right on day one?**

Two of them. First, set the effort parameter, which trades token spend for intelligence, to `xhigh`. That level is the recommended starting point for coding and agentic use cases on Claude Opus 4.8 and the best setting for most of them. Second, give the model a large max output token budget. At `xhigh` or `max` effort, Claude Opus 4.8 needs room to think and act across its subagents and tool calls. Begin with 64k tokens and tune from there. You can later experiment with other effort levels to adjust token usage and intelligence further.